Findings on a pull request can be closed by ID from a comment, up to eight at a time and at least one. Each ID looks like `f-1a2b3c4d`. Claude Approvals permits this only for people named in the `findings` list of the policy, and the commenter needs write access. The comment has to be new, with the command standing by itself on the first line. That command is `@claude approvals resolve <ids>`, where the finding IDs replace `<ids>`.